**Checking an external key config from a terminal**

Someone who wants to inspect one of their organization's CMEK external key configs from a shell needs two values: the config's ID and an Anthropic API key. With these stored in `EXTERNAL_KEY_ID` and `ANTHROPIC_API_KEY`, the following request to `api.anthropic.com` returns the config as a `BetaExternalKey` JSON object.

```bash
curl https://api.anthropic.com/v1/organizations/external_keys/$EXTERNAL_KEY_ID \
    -H 'anthropic-version: 2026-10-21' \
    -H "Authorization: Bearer $ANTHROPIC_API_KEY"
```

This is the Claude API's beta Get External Key endpoint, with Bearer authentication.